**`skills` in the Archive Session example response**

`skills` is a list inside the `agent` object of the session returned by the Managed Agents Archive Session endpoint (Claude API, beta). Every entry in the example has three fields: `skill_id`, `type` and `version`. Two types are shown, `anthropic` for the `xlsx` skill and `custom` for a skill whose ID starts with `skill_`.

```json
"skills": [
  { "skill_id": "xlsx", "type": "anthropic", "version": "1" },
  { "skill_id": "skill_011CZkZFNu9hAbo3jZPRgTmx", "type": "custom", "version": "2" }
]
```